**Q: I lead security at my company, and we're evaluating frontier AI providers. I heard Salesforce's trust officer has a list of questions for this. What are they?**

Meir Amiel, Salesforce's President and Chief Trust and Infrastructure Officer, gave his advice in an interview Anthropic published on December 18, 2026. It begins: "Don't stop at the policy level. Dig into the architecture and ask the hard questions." He named four things to ask:

- Who holds the keys?
- Where does the data actually live?
- Can an operator get into a running system without you, the customer, knowing?
- What happens if the software itself fails or is compromised?

Amiel addressed this advice to security leaders weighing frontier AI.